`budget_reached` marks the point at which a Claude Managed Agents (beta) session has hit its spending cap. The cap is `max_list_cost` in the session's `budget`, and it is compared with the session's running list cost, meaning its consumption priced at public list rates. When the total reaches the cap, the session issues no new model requests, pauses, and goes idle with this stop reason. A request that crosses the cap completes first.